Pulling a full month of Claude spend by cost code works best with daily buckets, since `time_bucket_width=1d` spans up to 31 days per call. An Enterprise organization using project tags enables the Analytics API, creates a `read:analytics` key, and sends the header `anthropic-beta: analytics-usage-cost-2026-08-24` to the beta cost report:

```
GET /v1/organizations/analytics/cost?starting_at=...&ending_at=...&time_bucket_width=1d&group_by[]=tags.claude_project[cost_code]&limit=1000
```

Request logs may capture tag filter text, because it's part of the URL. As a beta API, its paths and names may change.